**Q: Which effort level forces Claude to reason after each tool result? My UI shows a "reasoning" panel for every step.**

None does. Effort, the Claude API setting for how much work goes into a response, makes thinking more likely and longer as you raise it, but it doesn't promise thinking on every request. In a tool-use loop, your code returns tool results to Claude in follow-up requests, and a follow-up that only processes those results can skip thinking at any effort level, the highest included.

Build the panel so that a step without a thinking block is a normal state, for example by hiding it for that step. A missing block there doesn't mean your `output_config.effort` value was ignored.